**Getting requests flowing again after a monthly cap is hit**

A customer whose linked app has reached its monthly dollar limit has two ways forward. Waiting works, because refusals from that limit stop at 00:00 UTC on the first day of the following month. Acting is faster: an Admin or Billing member raises or removes the limit on the Linked platforms page, and the edit applies in about a minute. The setting involved is the app's spend cap in Linked billing, Claude Platform's beta feature for billing Claude API requests to customers.